**One promising idea left and little room to try it**

The last planned rounds of an eval loop sometimes arrive while results are still improving, or while a clear candidate fix for the Claude-powered app sits untested. Stopping cold at that moment leaves likely gains behind. The better move in `/claude-api hillclimb` is to say so plainly, note that the limit is near, and propose going further so the user can decide. This follows from reading the loop's budget as guidance rather than as a hard barrier.